A debate-practice app displays Claude's reasoning beside each rebuttal and keeps hour-long conversations going. It is leaving Claude Haiku 4.5 and a fixed thinking budget for Claude Opus 5.6 and adaptive thinking (`thinking.type` `"adaptive"`). Because the model changes too, two Claude API defaults shift under it.

The first affects the reasoning panel. Claude 4.7 and later models, which include Claude Opus 5.6, send back empty thinking text until `display` is set to `"summarized"`, so the app must set that value or the panel stays blank.

The second affects cost in long sessions. Claude Haiku 4.5 strips thinking blocks from earlier turns. Claude 4.6 and later models keep them in the context and charge for them as input. The developer should set `display` and then recheck input usage on a lengthy sample debate before switching users over.